A developer creating an agent in Claude Managed Agents can leave out the system prompt, tools, MCP server connections, skills, description, multiagent settings and metadata. Those map to the optional fields `system`, `tools`, `mcp_servers`, `skills`, `description`, `multiagent` and `metadata`. Two things cannot be skipped: a label that people can read and a choice of Claude model. These go in `name` (a string) and `model`, the only fields the agent object requires.